Claude credits and usage from a Claude plan are not included when a user signs in to a plugin with their Claude account. The sign-in serves two purposes only, which are creating an account and logging in. Anthropic stated this restriction in its December 16, 2026 announcement of the beta feature known as Sign in with Claude.